**`aws_region` in the Python `AnthropicBedrock` client**

`aws_region` sets the AWS region to which the Python `AnthropicBedrock` client sends requests for Claude on Amazon Bedrock. When the argument is missing, the SDK reads `AWS_REGION` / `AWS_DEFAULT_REGION` first. It then turns to the region configured for your boto3 session or AWS profile, including `~/.aws/config`. If no region can be resolved from any of these, it raises `ValueError`. This client states its region directly:

```python
from anthropic import AnthropicBedrock

client = AnthropicBedrock(aws_region="us-west-2")
```